Claude's legal MCP connectors are a set of more than 20 links between Claude and the software that legal teams already rely on. According to Anthropic's Claude changelog, their range runs from contract lifecycle systems and research platforms to document management and e-discovery. They were announced as new together with 12 practice-area plugins for legal roles, which sit on top of the connectors.